**Should customer sentiment count when routing tickets with the Claude API? Half my team says yes, half says no, and the prompt currently says nothing about it.**

Whichever way the team decides, the decision belongs in the prompt. When a customer expresses dissatisfaction, a classifier such as one on `claude-haiku-5-5` might put the emotion ahead of the underlying problem. A furious message about a failed install could then be treated as a matter of tone while the installation issue takes second place.

Give Claude directions on when customer sentiment should take priority and when it shouldn't. If routing should depend only on what the customer needs, tell Claude to ignore emotions. If sentiment matters in certain situations, describe those situations explicitly.